**My job reported success, but the agent was still working**

*Our Rust batch job for Claude Managed Agents marks a task complete on the line after the `while let` event loop. Now and then the task turns out to be half done. How?*

Leaving the loop doesn't prove anything about the turn. A session's event stream (beta, `client.beta().sessions().events()`) can end before the turn is over, and `stream.try_next()` can also fail early. Record completion only when an event tells you the session stopped:

```rust
Event::SessionStatusIdle(idle) => {
    if idle.stop_reason.kind() != "requires_action" {
        break;
    }
}
Event::SessionStatusTerminated(_) => break,
```

Even then, check `stop_reason` and `stop_details`, because a session can stop early, as with a refusal. If the stream ended or failed without either event, open it again, read the history with `events.list(&session.id).auto_pager()`, and skip the event IDs you already handled.